Checked exceptions are absent from the Anthropic Java SDK for four reasons. They are verbose to handle, and they encourage error handling at the wrong level of abstraction, where nothing can be done about the error. They are also tedious to propagate and work poorly with lambdas, both as a result of the function coloring problem. Kotlin omitted checked exceptions, which are widely considered a mistake in Java.